A consultancy piloted Claude Desktop with a third-party provider for some weeks before its administrator configured an organization ID. Analysts now want the sessions from those early weeks kept together with the organization's other sessions, and nobody wants to visit each laptop.

Claude Desktop v1.44121.1 (2026-09-02) added a beta boolean subfield for this, `claudeAiImport.automatic3pImport`. When it is `true` and `deploymentOrganizationUuid` (the organization ID) is set, the app copies that computer's earlier third-party sessions, those stored before an organization ID was configured, into the organization's session store. The copy runs in the background, once per device.

The default is `false`, so the administrator must turn it on. It is independent of the `enabled` subfield of `claudeAiImport`. Both conditions must hold, so `deploymentOrganizationUuid` has to be set alongside this JSON:

```json
{
  "claudeAiImport": {
    "automatic3pImport": true
  }
}
```